**Q: Several saved logins in `ant`. How do I see them and change the default?**

Two subcommands of the `ant` CLI for the Claude API handle this. Saved logins are called profiles. `ant profile list` lists them for inspection and marks the active one with `*`, while `ant profile activate <name>` switches the default profile.

```sh
ant profile list
ant profile activate <name>
```

Be aware that the default profile is the last credential source `ant` tries. An exported `ANTHROPIC_API_KEY` or `ANTHROPIC_AUTH_TOKEN` overrides it, so if activating a profile appears to change nothing, run `ant auth status` to find out which source won.